**Five mistaken beliefs about Claude in Amazon Bedrock, corrected**

Each statement below concerns the `bedrock-mantle` endpoint, where Amazon Bedrock serves Claude through the Messages API.

**"Agent Skills and the MCP connector come along with the Messages API."** They don't on this endpoint. Agent Skills, the MCP connector and programmatic tool calling make up the agent infrastructure that `bedrock-mantle` leaves out.

**"Those gaps mean Claude Managed Agents is missing from Bedrock."** Claude Managed Agents is available on Amazon Bedrock. It has a separate endpoint, client, setup and set of permission policy defaults. The `bedrock-mantle` unsupported list and the Messages API region table don't describe it; it has its own list of differences and its own regions.

**"Setting `fallbacks` gives the request a fallback."** That parameter controls server-side fallback, and `bedrock-mantle` doesn't offer it. The client-side fallback pattern is the replacement.

**"Every model in the Bedrock catalog is listed for global routing."** The global endpoint, which routes dynamically across all available regions, is listed for ten models: Claude Fable 5.1 and Claude Fable 5; Claude Opus 5.5, Opus 5, Opus 4.8 and Opus 4.7; Claude Sonnet 5.5 and Sonnet 5; and Claude Haiku 5.5 and Haiku 4.5. Claude Mythos 5.1 and Claude Mythos 5 have model IDs on this endpoint but are not among the ten.

**"Data retention questions are answered by Anthropic's documentation."** Amazon Bedrock governs data handling and retention for this service. The reference is the AWS page "Data protection in Amazon Bedrock".